**Q: I'm basing my own project on the CopilotKit finance assistant quickstart. I noticed `claude-lock.json` is ignored in claude-quickstarts, but I think I should be committing mine. Is that so?**

Yes, the quickstart's README says to commit `claude-lock.json` in a project of your own. The anthropics/claude-quickstarts repository ignores the file for a reason specific to it: every reader creates their own resources.

The file is written by `ant apply`, the `ant` CLI command that creates the Claude Managed Agent and its environment (the agent's container). It records the IDs of the agent and the environment along with the agent's version, and the server reads it at boot.